**Troubleshooting: Refresh doesn't link a Claude Platform organization**

The Verification Portal is where an organization links its cloud accounts (AWS accounts, Google Cloud projects, and Azure subscriptions). Clicking **Refresh** on an account that is already linked there can end without linking a Claude Platform organization. Two messages describe this outcome, and each one has its own fix, so read the text before acting.

*Symptom:* The portal says “No Claude Platform organization was found for this account”.

*Fix:* Consider when the Claude Platform organization was created. If that happened recently, wait a few minutes and click **Refresh** again.

*Symptom:* The portal says “The Claude Platform organization on this account is already managed under another Verification Portal profile”.

*Fix:* You have two options. Sign in as an admin of that organization, or contact Anthropic support at https://support.claude.com/en/articles/9015913-how-to-get-support.

The two messages point to different situations. In the first, the portal found no organization, and a short wait is the remedy for one that was just created. In the second, the organization exists, but a different Verification Portal profile manages it, so the remedy involves either an admin sign-in or support.

If the matching fix doesn't resolve the problem, more help with linked cloud accounts is available from your Anthropic account team or from Anthropic support.